Diagnosing a hotel's Wi-Fi complaints takes several steps: ping the access point, read its logs, test the uplink. To make the troubleshooting agent reason about each result, its developer has been injecting a "reflect before continuing" message after every step.

On the Claude API, adaptive thinking covers this. The request includes:

```
thinking: {type: "adaptive"}
```

With that setting, Claude automatically interleaves thinking between tool calls, so reasoning can happen after the ping result returns and before the next call is chosen. The injected messages are no longer the mechanism for getting reasoning in the middle of the agent loop.

Claude controls when and how much to think, determining the depth per request, and the developer has no token budget to tune. Model support for adaptive thinking should be checked before switching.